**Q: New to Google Cloud here. What do I put in the Authorization header to call Claude's Messages API with curl, and does it depend on who manages the service?**

It does not depend on that. For the beta Create a Message endpoint, the Google Cloud (Anthropic managed) example and the Google Cloud (Google managed) example share one authentication line:

```bash
-H "Authorization: Bearer $(gcloud auth application-default print-access-token)"
```

The `$(...)` part runs the gcloud command, which prints an access token from your application default credentials, and the shell inserts that token as the bearer value. Neither example sends an Anthropic API key. The two options do use different hosts: `claude.googleapis.com` for Anthropic managed and `aiplatform.googleapis.com` for Google managed.